**In what order do the arguments to `MessageCreateParams::new` go? A full example I can paste would help, since I've never called an LLM from Rust.**

Model first, messages second, `max_tokens` third. Here is a complete program for the Anthropic Rust SDK (in beta, async only), running on Tokio:

```rust
use anthropic::Client;
use anthropic::types::messages::{MessageCreateParams, MessageParam};

#[tokio::main]
async fn main() -> anthropic::Result<()> {
    let client = Client::from_env()?;

    let params = MessageCreateParams::new(
        "claude-opus-5-6",
        [MessageParam::user("What is the capital of France?")],
        16000, // max_tokens
    );
    let message = client.messages().create(&params).await?;
    println!("{}", message.text());
    Ok(())
}
```

`client.messages().create(&params)` sends the request to the Claude API, and `message.text()` gives you the reply's text. Because `main` returns `anthropic::Result<()>`, the `?` operator can propagate SDK errors.